While building document search for Claude at a veterinary supply company, a junior engineer notices that every stored list of numbers has a length of exactly 1.0. She wrote no code to make that happen and suspects a bug.

What she is seeing is normalization, a standard part of a retrieval-augmented generation (RAG) pipeline, which retrieves relevant text chunks for Claude's prompt. Each chunk is converted into an embedding, a vector of numbers. Before storage, each vector is scaled to a magnitude of 1.0. With an imaginary two-number embedding model, `[0.97, 0.34]` becomes `[0.944, 0.331]`, and `[0.30, 0.97]` becomes `[0.295, 0.955]`. Plotted in two dimensions, both points sit exactly on the edge of a unit circle.

The embedding API typically handles normalization automatically, which explains why her vectors arrived already scaled without any extra step in her code.